Package downloads create two egress needs for sessions on Claude Code self-hosted runners, a public beta feature of Team and Enterprise plans. Building or testing a repository whose dependencies must be installed takes access to the package registries those builds use, or to an internal mirror of them, over port 443 or whichever port the mirror uses. Installing a plugin, including an npm-source package or a plugin's Node.js dependencies, and running an `npx`-launched MCP server both take port 443 access to `registry.npmjs.org`.